What does a tunnel shield, and what is left over once it's in place? A reviewer who evaluates MCP tunnels in Claude Enterprise before a deployment has reason to ask both questions together, since a list of protections alone answers only the first. One reference topic takes up the pair, describing the protections that a tunnel gives along with whatever remains. Its title is Security model.